**How to Report Misconduct in anthropics/claude-code-playground**

The Code of Conduct of anthropics/claude-code-playground, the Anthropic DevRel team's GitHub repository of Claude Code setups, skills and demos, provides for reports of abusive, harassing or otherwise unacceptable behavior.

**Step 1: Check where it happened.** The Code of Conduct applies in all community spaces. It also applies in public spaces when someone is officially representing the community, for example by using an official e-mail address, posting from an official social media account, or acting as an appointed representative at an online or offline event.

**Step 2: Compare the behavior with the listed examples.** The document treats these as unacceptable:

- sexual attention or advances of any kind, and sexualized language or imagery
- trolling, insulting or derogatory comments, and personal or political attacks
- public or private harassment
- publishing someone's private information, such as a physical or email address, without that person's explicit permission
- other conduct that could reasonably be considered inappropriate in a professional setting

**Step 3: Choose a recipient.** A report may go to the community leaders responsible for enforcement, the maintainers listed in the repository's CODEOWNERS file, or to GitHub through its content reporting tools.

**Step 4: Know what follows.** According to the document, all complaints will be reviewed and investigated promptly and fairly, and all community leaders are obligated to respect the reporter's privacy and security. Leaders will take appropriate and fair corrective action against behavior they deem inappropriate, threatening, offensive or harmful. They may remove, edit or reject comments, commits, code, wiki edits, issues and other contributions that are not aligned with the Code of Conduct, and they will communicate the reasons for moderation decisions when appropriate.